**I heard Rakuten runs Claude agents on a timer to turn spreadsheets into reports. True?**

That's right. Rakuten teams use scheduled deployments in Claude Managed Agents, which run an agent on a cron schedule, to analyze spreadsheet data and produce a report or deck on a weekly or monthly schedule. Rakuten also describes a second use. It says: "Our power users put it on production logs and metrics, so a product manager can see the health of their application without creating an analytics dashboard." So the same scheduling feature covers both periodic reporting from spreadsheets and monitoring of application health.